**Q: I'm new to administering Claude Desktop. Users see an "Allow for all tasks" option on some plugin tools. What does it cover, and can I get rid of it?**

That choice arrived in Claude Desktop v6.28899.2 (2026-11-19) for third-party deployments. It applies to tools of a plugin's remote MCP server, and it appears in Chat and in Cowork's Manually approve mode.

Its reach goes beyond tasks that someone is watching. It also covers unattended scheduled Cowork tasks, unless `mcpScheduledTaskApprovalLifetimeDays` is set. To turn the choice off, set `mcpPersistentAlwaysAllowEnabled` to `false`. In the same release, that `false` value also made Claude ask again before reading or acting on a saved private-network site in the built-in browser.